An internal tools developer at a game studio is asked to build a web page where colleagues can request their own test environments. The infrastructure is already in Pulumi, and she needs her application itself to drive it in code.

The skill that fits is `pulumi-automation-api`, part of the Pulumi plugin for Claude. The plugin's listing says to load it when a user asks how to run Pulumi programmatically, how to embed Pulumi in an application, how to orchestrate multiple stacks in code, or how to build a self-service infrastructure portal. Her request page is a self-service portal, and driving Pulumi from her own code is running it programmatically, so two of those listed cases apply directly. If the page later has to coordinate several stacks, that question belongs to the same skill.